**Q: I was planning to set up WebSockets so Claude's replies show up progressively in our UI, since I figured that's how the Messages API streams. Is that right?**

Streaming on Claude's Messages API uses server-sent events, so that is the mechanism your code should consume from the API. A streamed response arrives incrementally: Claude starts sending output before the full response is complete, and your application handles each piece as it comes in. You can update the interface while the reply is still being generated, or perform other tasks in parallel. Users watch the output appear in real time, which can significantly improve the perceived responsiveness of the app. The stream includes deltas, meaning incremental pieces, for text, tool use, and extended thinking.